**Auto mode's remaining risk**

Auto mode, the Claude Code permissions mode in which Claude makes permission decisions for the user, reduces risk compared to `--dangerously-skip-permissions`, the flag that bypasses permission checks. It doesn't eliminate risk entirely, Anthropic says. For that reason Anthropic's March 24, 2026 announcement continues to recommend using auto mode in isolated environments.